Someone prototyping a crossword-clue generator sent Claude a bare sentence as the request body, as though typing into a chat box, and now wonders what shape the payload should take for one question and one complete answer.

A basic, non-streaming request to the Claude Messages API has a JSON body, passed with cURL's `-d` option, that holds three fields. `model` names the model, here `claude-opus-5-6`. `max_tokens` is a number, 16000 in this example. `messages` is an array of objects that each have a `role` and a `content`. The developer's sentence belongs in the `content` of a message whose role is `user`.

```bash
curl https://api.anthropic.com/v1/messages \
  -H "Content-Type: application/json" \
  -H "x-api-key: $ANTHROPIC_API_KEY" \
  -H "anthropic-version: 2026-10-21" \
  -d '{
    "model": "claude-opus-5-6",
    "max_tokens": 16000,
    "messages": [
      {"role": "user", "content": "Write a crossword clue for LIGHTHOUSE."}
    ]
  }'
```